The address api.pagespool.com is where Pagespool for Pandoc connects. Pagespool for Pandoc is one half of a two-part Claude marketplace plugin, paired with a component called markdown-to-word. Together these two make up what is included in Markdown to Word, Pagespool's plugin for turning Markdown into a Word document.